`anthropics/anthropic` is the only official source address for the Anthropic Terraform provider. The address is the value of `source` in the provider declaration:

```terraform
terraform {
  required_providers {
    anthropic = {
      source = "anthropics/anthropic"
    }
  }
}
```

The exact address matters for security. A provider runs with access to the user's Anthropic credentials, so one installed from any other address could read them.